**Q: I'm new to this. I assumed that anyone who joins a trial has to agree to have their samples kept for later research. Does Anthropic's clinical-trial-protocol skill write it that way?**

No, it treats that agreement as optional. The skill, which lives in the anthropics/healthcare GitHub repository, addresses this in its guidance for protocol Section 10.4, "Future Use of Stored Specimens and Data." Consent for future research use is collected either through a separate section of the informed consent form (ICF) or through a separate consent form. A person may consent to the study itself and still decline future use of their specimens and data. The choice is voluntary, and declining has no impact on that person's participation in the study.